Guest reviews from ninety hotels were being sorted by theme when the agent's turn failed. The session has sat still ever since, and the hotel group's developer wants to recover without discarding the analysis.

The job ran in Claude Managed Agents (beta) as workflow runs, which are background executions of programs the agent writes to direct many agents. The failed turn appeared as an idle with stop reason `retries_exhausted`. The server starts a new turn by itself when an ended run's result is still unread, so first confirm that the session really is staying idle.

If it is, read the `session.error` event that came before the idle. Fix the cause it reports, such as a billing failure. From there, two paths are open: send a `user.message` so the agent carries on, or read each run's `result` yourself.